Rosa runs a small ops team and starts a poller on the office server before lunch. When she returns, one agent job has gone nowhere, and she wonders whether it will be picked up again if she waits.

It will not. She is running the NVIDIA OpenShell self-hosted sandbox demo for Claude Managed Agents, found at `managed-agents/self-hosted-sandboxes/openshell` in anthropics/claude-quickstarts. There the host runs `ant beta:worker poll`, which claims work items and hands each one to the script `on-work.sh`. If that script exits non-zero, the poller stops the work item, and nothing retries it.

Causes to check include a missing OpenShell gateway (the local service that creates sandboxes), an image the gateway cannot find, and a policy OpenShell rejects. For the gateway, this command should print `Status: Connected`:

```sh
openshell status
```